**Q: My parser for Compliance API remote session messages throws on any control event value it hasn't seen before. Are those value lists fixed?**

They are open, so loosen the parser. A Control block is a content block with `type: "control"` that records an event such as a permission request or its answer, returned by GET `/v1/compliance/apps/sessions/remote/{claude_remote_session_id}/messages`. More values may be added to seven of its fields: `subtype`, `decided_by`, `scope`, `reason`, `approval_basis`, `caller_permission_mode` and `code`. The listed `subtype` values are `permission_request`, `permission_response`, `remote_tool_call` and `remote_tool_result`. A block with any other `subtype` can also carry further fields that your code doesn't know about. Keep such a block rather than treating it as an error.